**Clicking my Zoom Phone launch link does nothing. That has to mean I typed the scheme wrong, doesn't it?**

Not necessarily. A wrong scheme is only one of the causes named by the Zoom Phone preflight runbook, which is included in the partner-built Zoom plugin in Anthropic's knowledge-work-plugins repository. Its decision tree says that a URI click that does nothing points to an unsupported platform or client state, or to a wrong scheme. The link may be written correctly and still fail because of the platform or the state of the client. The runbook's check for the URI launch surface covers the scheme and the client: confirm that the endpoint uses a supported scheme, and confirm that the client is signed in.